**An update request that gets rejected after adding an MCP server**

Suppose a developer points an existing Claude Managed Agents session at a different MCP server and tries to supply new credential references in the same update. The server change is permitted through the session-local `agent.mcp_servers`, as are overrides of `agent.tools`, `title` and `metadata` (up to 8 key-value pairs). The rejection comes from the credential references, which can be set only at creation. The offending field is `vault_ids`.